Does the Amazon S3 bucket for your Sealed Safety Data have to be alone in its cloud account? No. Enterprise Frontier Safeguards (EFS, beta) lets you place a customer-owned storage bucket in an account that already contains other buckets. Anthropic still recommends an account with nothing but this bucket in it and with no past customer-owned storage use by another Anthropic organization, which it calls a dedicated account.